**`stop_reason` handling in the orchestration-mode subagent loop**

`stop_reason` decides what a subagent does next in Anthropic's Python orchestration-mode example for the Claude API, where each subtask runs as a nested agent loop. After the assistant content is appended, `pause_turn` triggers another request and `tool_use` proceeds to running the tools. Every other value ends the loop with the text blocks joined, and `max_tokens` adds a truncation warning.

```python
messages.append({"role": "assistant", "content": response.content})
if response.stop_reason == "pause_turn":
    continue
if response.stop_reason != "tool_use":
    text = "".join(
        block.text for block in response.content if block.type == "text"
    )
    if response.stop_reason == "max_tokens":
        text += "\n\n(warning: subagent response was truncated at max_tokens)"
    return text
```